**Q: I've used beta APIs before, so I figure I need to add the Claude Tag beta header myself when reading a Bundle with the Anthropic Terraform provider. Where does it go?**

You don't need to add it. The `anthropic_beta_claude_tag_bundle` data source, which looks up a Claude Tag Bundle, always sends `experimental-claude-tag-2026-10-21` in the `anthropic-beta` header.

Should you want more values in that header, the data source has an optional argument named `betas`, typed as a List of String. Whatever you list there is sent in addition to `experimental-claude-tag-2026-10-21` and in addition to the `betas` configured on the provider itself. The header thus combines three inputs: the fixed value, the provider's `betas`, and the data source's `betas`.